**When a picture and its words have to be judged jointly**

Consider an app where a user uploads an image along with some text, and the moderation decision depends on the two taken together. Comprehensive moderation in that setting needs a tool that can interpret more than one media type. Claude, Anthropic's large language model, fits because of its multimodal capabilities, which extend its analysis across both images and text.